**Q: `tasks/get` came back with `input_required`, but there's no question in it. Is the MCP server broken?**

No, the question is not supposed to be there. Under the persistent, Tasks-based workflow of Model Context Protocol SEP-2322 (Multi Round-Trip Requests, Final, created 2026-02-03), a client that sees `input_required` MUST call `tasks/result` to fetch the input requests. It SHOULD then build the results and send them with `tasks/input_response`:

```json
{
  "jsonrpc": "2.0",
  "id": 4,
  "method": "tasks/input_response",
  "params": {
    "inputResponses": {
      "echo_input": {
        "action": "accept",
        "content": { "input": "Hello World!" }
      }
    },
    "_meta": {
      "io.modelcontextprotocol/related-task": {
        "taskId": "echo_dc792e24-01b5-4c0a-abcb-0559848ca3c5"
      }
    }
  }
}
```

Here `echo_input` matches the key that the server used in `inputRequests`. Protocol changes made after the SEP was finalized appear only in the current MCP specification and its changelog.